An admin preparing `access_policies` rules for the Claude for Office add-in needs two answers about each Microsoft Purview sensitivity label: which value a statement should match, and whether the label is a sublabel. Both appear in the output of the PowerShell command `Get-Label`. The value to match sits in the `Guid` column. Sublabels are recognized by another column, `ParentId`, which is non-empty for them.